To trace individual calls, the developer of a birdwatching field-guide bot has been running a packet-inspection tool beside the Python app and copying header values by hand. The bot uses Claude Platform on AWS, and the app itself only ever handles the finished message.

The Python SDK can expose those headers directly. On the `AnthropicAWS` client, which is in beta, `with_raw_response` returns a response object that holds them:

```python
from anthropic import AnthropicAWS

client = AnthropicAWS()

response = client.messages.with_raw_response.create(
    model="claude-opus-5-6",
    max_tokens=1024,
    messages=[{"role": "user", "content": "How do swifts differ from swallows?"}],
)

print(response.headers.get("x-amzn-requestid"))  # AWS request ID
print(response.headers.get("request-id"))  # Anthropic request ID

message = response.parse()
print(message.content)
```

The first header is indexed in AWS CloudTrail and suits AWS support. The second is for Anthropic support. Calling `response.parse()` then yields the message, with the model's output in `message.content`.